Twenty seconds after starting a script that asks Claude for a portfolio review deck, Owen sees no file and reaches for the stop button. He is a consultant with a client call later that hour and assumes the run has hung.

A wait of that length is within expectations for Anthropic's PowerPoint skill (`pptx`). In the Claude Cookbook notebook "Claude Skills for financial applications", which runs in Python on `claude-sonnet-5-5` with Anthropic SDK 2.0.0 or later, the 5-slide investment committee deck has an expected generation time of 1-2 minutes. That deck consists of a title slide, a performance summary, sector allocation, risk analysis and recommendations, with a bar chart and a pie chart among them.

The notebook prints a notice before making the call, and Owen can add a similar line to his script:

```python
print("Generation time: 1-2 minutes")
```